Producing a 90-day proxy certificate for a local MCP tunnel (Claude Platform, research preview) differs slightly by operating system. In Windows PowerShell, the quickstart keeps the certificate signing request inside `data` and runs no `chmod`:

```powershell
openssl req -newkey rsa:2048 -nodes `
  -keyout data/tls.key -out data/server.csr `
  -subj "/CN=$env:TUNNEL_DOMAIN"
openssl x509 -req -in data/server.csr `
  -CA data/ca.crt -CAkey data/ca.key -CAcreateserial `
  -out data/tls.crt -days 90 -extfile data/tls.ext
```

macOS and Linux use `/tmp/server.csr` for the request and finish with `chmod 644 data/tls.key`. On both, `openssl req` creates the request and `openssl x509 -req` does the signing with the developer's certificate authority.